A freelance developer builds a tool that writes product descriptions for online furniture shops using Claude. Out of curiosity, one shop owner asks whether the AI marking in those descriptions works like a signature that names the developer or the studio behind the tool. The developer isn't sure what the mark contains.

What the owner is asking about is Anthropic's text watermark, which text from supported Claude models carries to mark it as AI-generated content. The answer is no: the watermark carries no information about the developer, and none about the developer's organization. It isn't a signature holding the freelancer's name or the studio's. It also adds no tokens or hidden characters to the descriptions. For more background to pass along, the developer can point the owner to Anthropic's news post "How Claude's text watermark works."